**What settles the question of Skill effectiveness?**

After editing a `SKILL.md` file, an author needs a dependable way to tell how well the Agent Skill now performs. A homegrown evaluation system can provide it, and building one is an option open to any developer, since a built-in mechanism for running Skill tests is not currently available. Whatever system runs them, the source of truth for effectiveness is the Skill's evaluations.